**Some requests think, others don't**

About a third of Claude Sonnet 5's triage requests included thinking in Anthropic's runs: 40 of 120 with prompt caching enabled, 41 of 121 without. Claude Sonnet 5.5 reached 38% on that job. Neither set of Messages API requests specified a thinking option, which leaves thinking at the model's default. For comparison, Claude Opus 5.5 thought in 79% of its requests on the 20-issue job while running at `medium`, its default effort.